**"Direct sharing is turned off for your organization": what now?**

*That message shows in the share dialog of a plugin I built in Claude. Fixable on my end?*

No, an Owner has to fix it. The message means that sharing plugins between members is switched off, either for your whole Claude organization or for your role in it. Ask an Owner of your Team or Enterprise organization to turn member-to-member sharing on. In the meantime the dialog works in one direction only. You can still open **Share** on the plugin and remove people who have access, but you can't add anyone until an Owner turns the setting on.